**How long a message thread lasts**

A message thread is a conversation that the Claude Messages API keeps on the server when requests include `thread` (beta). Its contents, which are the conversation, system prompt, and tools, are deleted no more than 1 hour after the thread's last use. The period is measured from the most recent use, not from creation, and 1 hour is an upper limit rather than a guaranteed lifetime.